A product manager building a checkout redesign messages the company's lawyer late in the afternoon: "Quick question, can we do this?" The lawyer has a dozen similar pings and no time to write a memo for each one.

The `is-this-a-problem` skill is built for that message. It belongs to the product-legal (Product Counsel) plugin in Anthropic's GitHub repository anthropics/claude-for-legal. It gives a fast triage answer by pattern-matching the question against the user's risk calibration, a table of what the company blocks and what it waves through, learned from its past launch reviews.

The skill is meant for prompts such as "is this a problem", "quick question", "can we do X", "do I need legal review for" or "sanity check", or for a pasted question from a product manager. Like every output of the plugin, the answer is a draft for attorney review and not a legal conclusion.